The users table of a note-taking app is keyed on email, and its developer plans to find people arriving from a Claude login the same way. She also copied a test account's identifier into production and wonders why it never matches.

Sign in with Claude (in beta) identifies a person by the `sub` claim in the ID token, the JWT that Anthropic signs. Account lookup goes by `sub`, not by email address. The value is the same every time a person signs in to one OAuth app, so it recognizes returning users. It is specific to that app, though: every app gets a different `sub` for the same person, her own test and production apps included, which explains the mismatch. When an account already holds the incoming `sub`, her back end starts its own session for the user.